Knowing that a streamed Claude API message has ended and knowing why it ended are two separate pieces of information, and they come in two separate events. The reason, such as `end_turn`, `max_tokens` or `tool_use`, is the `stop_reason` value, and the event that delivers it is `message_delta`. The signal that the message is complete comes once, at the very end, as `message_stop`. A handler that branches on the stop reason therefore watches for `message_delta`.